**Payees, addresses and URLs: two safe ways to obtain them**

Payee, address and URL values in a risky step need a source other than Claude's call. An application using async tools on the Claude Messages API (slow calls whose results it sends later) has two options:

- The tool takes an ID, and the application looks up the value that belongs to it.
- The application checks the value against a list that it keeps.

The pattern to avoid is using such a value straight from Claude's call.